**I counted eight skills bundled in the Windsor.ai for E-commerce plugin for Claude. Did I get that right, and what are they called?**

Eight is correct. The Windsor.ai for E-commerce plugin in the Claude marketplace includes these skills:

- `amazon-seller-central`
- `ecommerce-get-started`
- `ecommerce-insights`
- `ecommerce-manage`
- `google-merchant-center`
- `klaviyo`
- `shopify`
- `woocommerce`

Five of them are named after a single platform: Amazon Seller Central, Google Merchant Center, Klaviyo, Shopify and WooCommerce. The other three begin with `ecommerce-` and deal with setup, reporting and confirmed changes across several platforms.